Removal sessions on the transcripts and review roles of a customer's Enterprise Frontier Safeguards (EFS) S3 bucket for Claude Platform are open to just three named Anthropic roles. A review session with source identity `anthropic-efs-review-removal` can be opened by `anthropic-review-broker-cases` or `anthropic-review-broker-aws`. A transcripts session with `anthropic-efs-transcripts-removal` can be opened by `anthropic-storage-broker-transcripts` alone. Any other principal asking for those identities is denied `sts:AssumeRole`. The CloudFormation template enforces this through a statement with the Sid `OnlyNamedRolesMayRemove`.